**Case study: a second kubeadm cluster with the same issuer URL**

A company authenticates pods to the Claude API with Workload Identity Federation (WIF), which exchanges a Kubernetes-signed service account token for an Anthropic access token. Its first cluster reports the issuer `https://kubernetes.default.svc.cluster.local`. Since that address is unreachable from the public internet, the federation issuer uses `inline` mode: the cluster's JWKS, the key set Anthropic uses to validate token signatures, was pasted in by hand.

The company builds a second cluster that reports the same URL and signs with its own key. An engineer copies the pod spec across unchanged, and the exchange fails with `401`, `authentication_error`, `Authentication failed`. That opaque response does not say why. The place to read the deny reason is the Claude Console's authentication history page, `https://platform.claude.com/keys/workload-identity?tab=history`.

The engineer suspects the keys first, since a JWKS mismatch is the most common Kubernetes-side cause of failure. For an `inline` issuer the remedy starts by fetching the keys again:

```bash
kubectl get --raw /openid/v1/jwks
```

With a single cluster, updating the issuer with that output would finish the job. Two clusters sharing a URL call for a different layout: each cluster's JWKS is registered as a federation issuer of its own, and each rule is bound to that one issuer. The engineer leaves the first issuer alone and creates a second issuer and rule.

While writing the new rule, the team keeps its `match` block as tight as the workload permits, using the four recommended practices:

- namespace and service-account name pinned,
- an audience always set,
- one rule for each namespace,
- inline-JWKS issuers limited to a single cluster.